Gwen, a risk officer, is preparing questions for the legal team about an AI law: how seriously it treats each kind of system, what it makes companies do, and what happens to those that fall short.

The reg-gap-analysis skill, from the ai-governance-legal plugin in Anthropic's claude-for-legal repository, has Claude research all three for each regime before any gap analysis.

For risk tiers, Claude identifies how the regime distinguishes prohibited, high-risk, limited-risk and minimal, and what falls in each. For substantive obligations, the skill lists transparency, documentation, human oversight, bias testing, registration, incident reporting and vendor flow-down, meaning obligations passed to or from AI vendors. For enforcement, the research covers which regulator enforces, what penalties apply, and whether there is any private right of action. These findings are to be cited to the regulatory text with pinpoint references.